`tool_name` and `tool_info` values are worth logging and reviewing regularly in an Inference hooks AI security server (Claude Enterprise only), so that rules can be checked against the organization's own traffic. The protocol defines these fields but not the values a given tool arrives with: names, `input` fields, and `tool_info` values can vary by Claude product, by conversation, and over time. Unseen names will turn up, so the server needs a deliberately chosen verdict for calls that match no rule.